**Where is the option to assign Workspace Billing?**

*New to administering Claude Platform. I see people holding Workspace Billing and Workspace Admin in workspaces nobody added them to, yet I can't find a way to hand out Workspace Billing myself.*

Both observations trace back to organization roles. Two of them carry automatic workspace access: an organization admin gets the Workspace Admin role in all workspaces, and an organization billing member gets the Workspace Billing role. That explains the people you never added.

You can't find a control for Workspace Billing because it cannot be assigned manually. The role is inherited from holding the organization `billing` role, and that is its only origin. Anyone who should have Workspace Billing needs the organization `billing` role.